Some failed attempts to register a Google Cloud bucket for Enterprise Frontier Safeguards (beta) customer-owned storage need only a change on your side. If your organization has registered the same bucket before, look up its External Storage record with `GET /v1/organizations/external_storage` and reuse that `id`; the Admin API signals this case with `storage_already_registered` in `error.details.error_code`. If the region isn't supported, move to `us-east5` or to one shown in the Claude Console's **Connect storage** dialog. That second case carries the code `unsupported_region`.